Reranking models are slower but more accurate than first-pass retrieval methods, according to the Claude Cookbook guide "Enhancing RAG with contextual retrieval" (September 13, 2024). Embeddings and BM25 are optimized for speed across millions of documents. A reranking model works on a smaller candidate set that those methods have already produced, so it can afford deeper analysis. The guide describes the result as a speed/accuracy trade-off that works well in practice for RAG retrieval.